**Letting Claude run your slash commands, and debug logs in a file**

Debug logs from Claude Code's `--debug` flag started going to a file on September 23, 2025, which made them simple to tail and filter. That release, version 1.0.123, also gave Claude a way to call the user's own slash commands itself. The tool that made this possible was named SlashCommand.